Keeping exploit code away from production systems takes stronger isolation than reading source code does. Running a scan target together with its proofs of concept (PoCs) calls for a full VM or a microVM like Firecracker, with outbound traffic locked down, whereas containers are fine for an agent that is reading code to discover bugs. In either setup, `.env`, `~/.ssh` and `~/.aws` credentials must stay out of the agent's reach. This approach of fitting isolation to the threat model comes from Anthropic's guide "Using LLMs to secure source code" (May 27, 2026).